A Makefile target in a birdwatching app's repository shells out to curl for a week of daily usage by model, using this legacy Usage and Cost API path:

`/v1/organizations/usage_report/messages?starting_at=2026-09-01T00:00:00Z&ending_at=2026-09-08T00:00:00Z&group_by[]=model&bucket_width=1d`

The maintainer wants it as a Python script on the Usage and Cost Analytics API (beta). The equivalent call with the Python SDK is:

```python
import anthropic

client = anthropic.Anthropic()

rows = client.beta.organization.analytics.usage.list(
    starting_at="2026-09-01T00:00:00Z",
    ending_at="2026-09-08T00:00:00Z",
    time_bucket_width="1d",
    group_by=["model"],
    limit=1000,
)

for row in rows:
    print(row.starting_at, row.group.model, row.usage.total_tokens)
```

The dates, the grouping and the credential carry over, while `bucket_width` turns into `time_bucket_width`. `limit=1000` is the maximum page size, now counted in rows. The SDK adds the beta and version headers and follows pagination. Output is ranked by total tokens, not by date, and a day on which a model had no usage prints no line.